In a thread that already exists, a member who wants product-analytics answers should name Amplitude in the request to Claude, asking Claude to use it. A thread started fresh needs no such prompt, because it gains access automatically. Both cases assume a channel where the admin has turned on the Amplitude connector for Claude Tag.